**`source` values in Agent SDK and `-p` sessions**

`source`, on Claude Code's OpenTelemetry event `claude_code.tool_decision`, says where a tool permission decision came from. In Agent SDK and non-interactive `-p` sessions, a call that matches a saved rule or session grant can report one of these values instead of `"config"`:

- `"user_permanent"` for an allow rule in personal settings
- `"user_temporary"` for a session grant
- `"user_reject"` for a deny rule in personal settings